Four Claude Managed Agents API features can be seen together on one screen of a Next.js app. A `multiagent` coordinator passes its draft to a reviewer agent in a session thread. `agent_with_overrides` overrides the model for a single session. `injection_location` sets the request location where vault credentials are injected. `event_deltas` on the session event stream delivers output token by token. The app plans national-park road trips directly on a session, without a database or chat framework, and Anthropic's claude-quickstarts repository lists it as Managed Agents: Road Trip Planner.